**Q: My server denied a code file, yet its text still seemed to go through. How?**

The Claude app can read a plain text or code file itself and send its text with the message, as it usually does in the unified Claude experience. If the app also uploads a copy, denying that copy might not stop the text.

File checks (beta, Claude Enterprise, claude.ai) don't apply to text sent this way, and pasted text and voice text travel the same route. The text can be stored before your AI security server answers. Only an Inference hooks prompt check can see it, and of a long text it might see only part, or nothing. Keep **Check prompts and tool calls** on.